Effort and model choice are tradeoff levers on the Claude API: they exchange cost for intelligence. Their savings ceiling is found by taking Anthropic's published tradeoff curves, located on the Cost Optimization page, and applying them to the places where spend is most concentrated. The result is reported as a range and not as one number, since the quality cost of the change stays unknown until an eval has run on the project's workload.